`archivedAt` is the property that records when a Claude Managed Agents agent was archived. In the Anthropic PHP SDK (1.0.0+) it is read from the object that `$client->beta->agents->archive()` returns. That call needs nothing but the agent's ID, unlike `update()`, which is also given a `version:` argument.

```php
$archived = $client->beta->agents->archive($agent->id);
echo "Archived at: {$archived->archivedAt->format(DateTimeInterface::ATOM)}\n";
```